Diego's research assistant delegates jobs to helper agents, and his handler crashes now and then because the answer text is missing. Some jobs finish right away, some keep running in the background, and some run in the cloud, yet his code treats them all alike.

In the TypeScript Agent SDK, the `Agent` tool returns a subagent's result as `AgentOutput`, a union discriminated on `status`. The value is `"completed"` for finished tasks, `"async_launched"` for background tasks, and `"remote_launched"` for tasks that Claude Code dispatched to a cloud session. Only the completed variant has `content`, so Diego should branch first:

```typescript
import type { AgentOutput } from "@anthropic-ai/claude-agent-sdk/sdk-tools";

function describe(out: AgentOutput): string {
  switch (out.status) {
    case "completed":
      return out.content.map((block) => block.text).join("\n");
    case "async_launched":
      return `Background: ${out.agentId}`;
    case "remote_launched":
      return `Cloud: ${out.sessionUrl}`;
  }
}
```

Checking `status` lets TypeScript narrow to the right fields.